`has_more` set to `false` is the one signal that paging through the Activity Feed (`GET https://api.anthropic.com/v1/compliance/activities`) in Anthropic's Compliance API is finished. The field is independent of page size. A response can carry fewer activities than the `limit` parameter allows and still report `has_more` as `true`, which means further activities remain to be fetched. A client keeps requesting pages for as long as the field is `true`, whatever the length of the `data` array.